Staging shows two outbound hosts for a marina's berth-allocation agent server, while production shows seven. The developer suspects something stray.

Besides its inference provider (the service answering model calls) and its database, a self-hosted Claude Managed Agents server has destinations that depend on configuration:

- Services that issue its model-call credential, if it gets that from a service
- A cloud provider's model-listing service, if the provider lists models separately
- An OpenTelemetry collector
- Identity providers listed for single sign-on
- A secret manager or key management service, plus the services issuing the credential for it
- Any other service that you configure it to call

Allowed MCP servers and Git hosts, listed OAuth authorization servers, and permitted token endpoints are expected too. Write down the hosts that production uses for all of these, then search the egress proxy or firewall log. Any other host is the unexpected traffic.